# Hooks and SDK events: Claude Code additions of January 2026

Claude Code hooks are tied to named events, and several January 2026 releases extended what hook authors and SDK developers could do.

**The `Setup` event.** Version 2.1.10, released January 17, 2026, added a hook event called `Setup`, meant for repository setup and maintenance operations. Three CLI flags could trigger it:

```bash
claude --init
claude --init-only
claude --maintenance
```

**Extra context from `PreToolUse`.** One day earlier, version 2.1.9 (January 16, 2026) added support for `PreToolUse` hooks to return `additionalContext`. The recipient of that context is the model, so a hook on this event gained a way to pass information to Claude.

**A longer timeout.** Version 2.1.3 (January 9, 2026) had already changed the execution timeout for tool hooks from 60 seconds to 10 minutes.

**Replay in the SDK.** For developers building on Claude Code's SDK, version 2.1.19 (January 23, 2026) added replay of `queued_command` attachment messages. They were replayed as `SDKUserMessageReplay` events, on the condition that `replayUserMessages` is enabled.

The additions serve different jobs. A team that wants to prepare or maintain a repository from the command line needs the `Setup` event and one of its three flags. A hook author who wants the model to receive additional information returns `additionalContext` from a `PreToolUse` hook. An SDK developer who wants to see `queued_command` messages as events enables `replayUserMessages` and handles `SDKUserMessageReplay`.